**Quality at what price and what speed**

"Which configuration passes more cases?" is seldom the whole question when a team evaluates a Claude application. The team usually needs to learn how much quality its money and its waiting time can buy, and a lone pass rate rarely tells it that. A useful results table therefore lists cost and latency beside the quality score of every variant, leading with absolute values, so the trade-offs can be read directly. Those figures also have to come from the tested model's behavior, free of effects from the eval's own scaffolding. Checking this is called metrics hygiene.